The labels seem to vanish somewhere between a seed-swap community's PHP code and Claude. The developer tagged every planting question with an identifier before submitting the group, yet the outgoing requests carry no identifier field that the API expects. His code reads:

```php
['customId' => 'req-1', 'params' => [...]]   // wrong spelling
```

The lowercase `d` is the cause. With the Message Batches API in the Claude PHP SDK, a key spelled `customId` goes out exactly as written, so the request ends up with no `custom_id`. Two spellings work in the `requests:` array given to `$client->messages->batches->create()`:

```php
['customID' => 'req-1', 'params' => [...]]
['custom_id' => 'req-1', 'params' => [...]]
```

The fix matters beyond the request itself. Batch results come back in any order, and this ID, read afterwards as `$entry->customID`, is how each answer is matched to the question that produced it.